Kwame's identity system issues tokens that last fifteen minutes. His Claude Code sessions export telemetry correctly at first, and then the collector starts rejecting the data partway through long sessions.

He supplies those tokens through `otelHeadersHelper`, the key in `.claude/settings.json` naming a script that generates OpenTelemetry headers. Claude Code reruns that script to refresh tokens, but by default it does so every 29 minutes. A fifteen-minute token expires well before the next run.

The environment variable `CLAUDE_CODE_OTEL_HEADERS_HELPER_DEBOUNCE_MS` changes the interval. Kwame sets it to a period shorter than his token lifetime, so the helper hands over a new token before the old one lapses. A team whose tokens outlive 29 minutes can leave the default alone.

The helper and its refresh cycle apply only when exporting over `http/protobuf` or `http/json`. With `grpc`, only static headers variables such as `OTEL_EXPORTER_OTLP_HEADERS` are used.